**Q: Which roles does Anthropic's "The AI investment firm" cover in its operating model?**

Ten seats, meaning roles or teams at the firm, grouped into three offices. Four belong to the front office: research and diligence, quantitative research, portfolio management and deals, and trading and execution. The middle office has three: risk management, compliance and legal, and operations. The back office also has three: fund finance and treasury, investor relations, and a single combined seat for engineering, data, and security. For every one of the ten, the chapter "The new operating model" lists the work that Claude takes on beside the work that stays with the team.